Trust comes before the allowlist when a company-run certificate authority issued the certificate for a Model Context Protocol (MCP) host. In self-hosted Claude Managed Agents, adding the host to the allowlist and applying that change is the second step. The first is to save the authority's certificate under the name `ca.pem` and hand it to your self-hosted server.